**I took "Diligence" in the AI Fluency for K-12 Educators course to mean proofreading whatever the AI gives me. Is there more to it?**

Checking is one part, but the term is broader. Claude Academy's AI Fluency for K-12 Educators course defines Diligence as verifying, attributing and owning the final product. To verify, you compare the AI's output with what you already know. To attribute, you are transparent about the role AI played. To own the product, you stand behind the result yourself. If you used AI to help interpret survey results, for instance, Diligence would have you test its reading against your own knowledge, be open that AI was involved, and accept responsibility for the conclusions you share.